**Q: On our Claude Code self-hosted runner I wanted sessions to use an existing checkout, so I planned to symlink the repo path under the base folder. Is that the way?**

No, a repository's path under the base folder can't be a symbolic link. Use `--repository-folder` instead. Claude Code 2.1.328 (November 19, 2026) added this self-hosted runner option to name the folder that sessions use for a repository, in place of its path under the base folder. It was added for runners at `--capacity 1`.

The same release also changed self-hosted runners at `--capacity 1` to refuse a session earlier when the path of a repository it pushes to is a symbolic link.